**Computer use in the Claude Code CLI**

Computer use is a Claude Code CLI feature that lets Claude open apps, click, type, and see the screen on a Mac, working the way a person at the machine would. Within a single conversation, Claude can write a Swift app, compile it, launch it, click through every button, and screenshot the result. The feature needs macOS 14 or later and an interactive session. It is available on Pro, Max, and Ultra plans and is in public beta on Team and Enterprise plans.